Owen, a lab technician who scripts in his spare hours, has just seen `Plugin is now active.` after installing `mcp-server-dev` in Claude Code. He wants Claude to reach his instrument logs but does not know what to type next, or whether the thing he needs should run on his own machine or be hosted somewhere.

The plugin includes a build skill, which he starts at the Claude Code prompt:

```
/mcp-server-dev:build-mcp-server
```

Claude asks about his use case and then scaffolds an MCP server, a program that gives Claude Code access to tools, databases or APIs through the Model Context Protocol. The result is one of two kinds: a remote HTTP server, or a local stdio server, which runs as a process on his machine. The skill comes from the official plugin, so anyone who lacks it first runs `/plugin install mcp-server-dev@claude-plugins-official`.